Some teams want to stay on `/chat/completions` and leave client timeouts alone, yet still avoid timeouts when Claude thinks at length behind LiteLLM. That route, like LiteLLM's other OpenAI-format routes, removes the empty events with which the Claude API keeps a stream open during thinking. On a LiteLLM proxy, the fix is a single configuration-file entry: the value `15`, placed under `litellm_settings`, for the key `sse_keepalive_ping_interval_seconds`.